**Q: For the Model Update in a grades 3–5 `k12-lesson-plan-creation` science lesson, a neatly labeled diagram is enough, right?**

Labels alone fall short. Anthropic's skill, through its science reference, requires student models in grades 3–5 to be mechanistic, which means they show how and why rather than just label what. During the 5-minute Model Update, students add to or revise their model to bring in the new understanding from that day, considering what changed and what the model now shows that it didn't before. The reference gives a test among its non-negotiables: "A labeled diagram that could have been drawn before the lesson is not a model revision."